**Q: Claude Code's rewind menu shows "Summarize from here" and "Summarize up to here". Which is which?**

They cover opposite sides of a checkpoint, the revert point that each of your prompts creates. "Summarize from here" summarizes everything after the checkpoint. Pick it when you had a side conversation and just want to free up some space. "Summarize up to here" summarizes everything before the checkpoint. That one fits a session with a long setup phase you want to compress while the implementation parts stay intact. Both appear in the rewind menu, which opens when you double-tap Escape on an empty prompt.